Approximately matching text doesn't qualify when Claude asks for a replacement, and neither does text that shows up twice. The old text has to match exactly, at one location. Checking this falls to your application, which should return a suitable error message whenever the count of matches is anything other than one. The command that works under this rule is `str_replace`, part of the Claude API's text editor tool, `str_replace_based_edit_tool`.